A new product engineer has two bracket designs on his desk and Claude for Manufacturing installed, but he can't remember which of the plugin's skills compares designs or what to call it.

He doesn't need the name. In Claude for Manufacturing, the user describes the need and the matching skill picks it up. The one for his problem is `trade-study-report`, which turns a weighted matrix of design options into a scored comparison and a decision memo. Its description lists the requests it is meant for:

- "compare these options"
- "write the trade study"
- "which design should we pick"
- "score these against the requirements"
- "how sensitive is this decision to the weighting"

Since he wants a recommendation between the two brackets, "which design should we pick" fits. If he later worries that his cost weight drove the answer, the last phrase covers that question.